**Briefing: how tres-wallets-upload decides which platforms are valid**

*Subject.* tres-wallets-upload is the wallet onboarding skill in the TRES Finance plugin for Claude Code. Every on-chain wallet it adds needs a network drawn from `ParentPlatform`, an enum in the TRES MCP schema.

*Where the values come from.* Step OC-3 tells Claude to always pull them live and never hardcode them:

```graphql
# Via TRES MCP introspect tool:
introspect("ParentPlatform")
```

The returned list serves two purposes: the network dropdown and validation. The skill states that it requires the TRES Finance MCP server connected at https://ai.tres.finance/mcp.

*Whether the fetch can be skipped.* It cannot. The skill's execution rule lists the schema fetch, alongside the existing-wallet check and the batch mutation, as a mandatory API step, even when the outcome looks obvious or time is short. More broadly, steps may not be skipped, merged or reordered, and each must be verified as complete before the next begins.

*Separating on-chain platforms from exchanges.* To narrow the enum to on-chain platforms, the skill gives a local heuristic list of values to exclude. It names exchanges such as BINANCE_EXCHANGE, COINBASE, KRAKEN and OKX, custodians such as FIREBLOCKS, BITGO and ANCHORAGE, and banks such as CHASE and BANK_OF_AMERICA. Anything absent from the list counts as an on-chain wallet that requires a standard blockchain address.

*Limit of the heuristic.* The exclusion list is not authoritative. The authoritative live list of supported exchanges is fetched in Step EX-1 of the skill's Exchange Flow.